On Monday morning, a county help desk forwards a vague ticket to the tenant administrator: "Some people in the assessor's office couldn't get into Claude last week." The ticket has no names and no dates.

The administrator can find both in Claude for Government. On the Identity and access page, the **Rejected sign-ins** list shows people who tried to sign in and were turned away, for example because no routing rule matched them. A routing rule places a person in an organization when they meet its condition. Each entry in the list shows who tried and when.

To investigate one person, the administrator clicks **Test in preview** on the entry. That loads the person's email address into **Preview routing**, the tool that shows how an address would be routed without changing anything.